# Two annotated diffs: replacing rejected thinking types on Claude Opus 5.6

Claude Opus 5.6 returns a 400 error for two `thinking` settings inherited from other models. Each diff below swaps the rejected setting for adaptive thinking and an effort level, which controls how much the model thinks.

**Diff 1: a Python Messages API call from Claude Opus 4.6.** The same change applies to budgets from Claude Opus 4.5 and 4.1.

```diff
 client.messages.create(
-    model="claude-opus-4-6",
+    model="claude-opus-5-6",
     max_tokens=16000,
-    thinking={"type": "enabled", "budget_tokens": 10000},
+    thinking={"type": "adaptive"},
+    output_config={"effort": "medium"},
     messages=[{"role": "user", "content": "..."}],
 )
```

Changing only the model line would produce an error that spells out the other two edits:

```text
"thinking.type.enabled" is not supported for this model. Use "thinking.type.adaptive" and "output_config.effort" to control thinking behavior.
```

The value `medium` was not derived from 10000. It is where testing begins, and `low`, `high`, `xhigh` and `max` should be tried against it on real tasks.

**Diff 2: a JSON request body from Claude Sonnet 5.5.** Here `between_tools` had turned off up-front thinking.

```diff
 {
-  "model": "claude-sonnet-5-5",
-  "max_tokens": 4096,
-  "thinking": { "type": "between_tools" },
+  "model": "claude-opus-5-6",
+  "max_tokens": 16000,
+  "output_config": { "effort": "low" },
   "messages": [{ "role": "user", "content": "..." }]
 }
```

This version deletes `thinking` instead of rewriting it, and setting the type to `"adaptive"` would be equally valid. Choosing `low` keeps thinking small without turning it off, which is why `max_tokens` rises to make room.